Claude Fable 5 handles visually demanding input better than Claude Opus 4.8 does. Its interpretation of detailed screenshots, web applications, and dense technical images is substantially more accurate. The added accuracy often comes with lower output, since Claude Fable 5 frequently uses fewer output tokens on this kind of image. The token reduction is common but is not promised for every request.